# Worked Example: A Material Designer Built on Parallel Claude Requests

**The application.** A user uploads an image of a part and receives a recommendation for the best material to make it from. The candidates are metal, polymer, ceramic, composite, elastomer and wood.

**The design to avoid.** The first idea is one request containing the image and a prompt that asks Claude to pick among the six materials. Filling that prompt with detailed criteria for all six creates a pitfall: Claude might get distracted while trying to weigh the pros and cons of every material at once.

**Step 1: repeat the image, vary the prompt.** The application uses a parallelization workflow, in which a task is divided into sub-tasks that run simultaneously and are then combined. It sends the same image to Claude several times, and each request has a prompt about one material only:

| Request | Input | Question |
|---|---|---|
| A | Image + metal criteria | Is metal suitable for this part? |
| B | Image + polymer criteria | Which polymer options fit? |
| C | Image + ceramic criteria | Is a ceramic material appropriate? |

The remaining materials get their own requests in the same way. Each prompt can include whatever matters for its material, such as strength requirements, temperature resistance or manufacturing constraints.

**Step 2: aggregate.** After all the individual analyses have come back, the application makes one last request to Claude, called the aggregator. It contains every specialized analysis and asks Claude to compare them and give a final recommendation.

**Result.** In that last request Claude is not comparing the materials from scratch. The detailed evaluations already exist, so its job is to assess them and identify the most promising material for the part.